**Page size when listing a workspace's service accounts**

A page holds up to 20 service account members when no size is requested from the beta Claude API endpoint List Service Account Workspace Members. Callers can choose any size from 1 to 100, and the largest page is requested like this:

```
GET /v1/organizations/workspaces/{workspace_id}/service_accounts?limit=100
```

The optional query parameter controlling this count is `limit`. Workspaces with more members than fit on one page need cursor pagination through `next_page`.